**AI-Powered and Simple Notification patterns**

AI-Powered is the preferred listener pattern in the listener-creator skill of Anthropic's email-agent demo (claude-agent-sdk-demos repository). It runs a basic filter on sender or type, calls an AI agent for classification, acts on the AI result, and notifies if the email is important. Simple Notification is a second pattern: a sender-only filter, a notification, and an optional star or label. The skill says to use Simple Notification sparingly and only when the trigger is purely identity-based, as in "notify me about ALL emails from X".